Priya maintains an internal admin dashboard for her company's Claude usage. When a colleague clicks one team's row, she wants the detail panel to show that team's name, tags and creation date. She already has the ID stored, so she only needs the record for that one item.

The Claude API's Get Workspace endpoint fits this need. It retrieves a single Workspace in an organization, and it is a GET request to `/v1/organizations/workspaces/{workspace_id}`. Priya's backend substitutes the stored ID into the path:

```bash
curl https://api.anthropic.com/v1/organizations/workspaces/$WORKSPACE_ID \
    -H 'anthropic-version: 2026-10-21' \
    -H "Authorization: Bearer $ANTHROPIC_API_KEY"
```

A 200 response carries a `Workspace` object, whose fields such as `name`, `tags` and `created_at` fill her detail panel.